Suppose a 150,000-token prompt goes to Claude Haiku 5.5 through the Claude API. Because it exceeds 100,000 tokens, the model's higher long-context prices apply. If inference is also kept on US-only infrastructure, those higher prices are multiplied by 1.1, so the request carries both increases. Global routing avoids the 1.1x factor and leaves the long-context prices as they are. The request parameter that triggers the multiplier is `inference_geo` with the value `"us"`.